An infrastructure engineer, Kwame, uses Claude Code on a Mac with its sandbox turned on. Network traffic goes through a custom MITM (man-in-the-middle) proxy that he configured with `httpProxyPort`. Commands such as `terraform` and `gh` can't verify TLS certificates in this setup, so he has been running them himself in a separate window.

Claude Code 2.1.69 (March 5, 2026) added a setting for this combination: `sandbox.enableWeakerNetworkIsolation`. It allows Go programs like `gh`, `gcloud` and `terraform` to verify TLS certificates when a custom MITM proxy is used with `httpProxyPort`. Kwame's tools are Go programs and his proxy is set up that way, so he enables the setting in his Claude Code settings.

The setting is macOS only, so it does nothing for a colleague with the same proxy on another operating system.